`PostModelSwitch` is a Claude Code hook event, available in v2.1.251 or later, that runs after the session's model changes. Its JSON input carries the same fields that a `PreModelSwitch` hook receives before a switch: `from_model`, `to_model`, `requested_model`, `source`, `context_tokens`, `prompt_cache_warm`, `cache_ttl`, `estimated_cache_write_usd` and `pricing`, alongside the input fields common to all hooks. The `hook_event_name` field is set to `"PostModelSwitch"`, and `source` has two extra possible values, `"auto"` and `"resume"`.

```json
{
  "hook_event_name": "PostModelSwitch",
  "from_model": "claude-sonnet-5",
  "to_model": "claude-opus-5",
  "requested_model": "opus",
  "source": "command",
  "context_tokens": 182340
}
```

The example shows only some of the fields.